Whether a company builds AI, deploys it or does both decides which details Anthropic's AI Governance plugin writes down about it. For a builder, the plugin captures what kind of AI is built, for which customer segments, whether models are trained or fine-tuned, and whether the AI makes consequential decisions. For a deployer, it captures the tools in use, the points where AI touches product or operations, and who owns the vendor relationship. These fields, along with the Builder / Deployer / Both role itself, sit in the Company profile section of the `ai-governance-legal` practice profile template.